# Code review: reading the confirmation after a memory store is deleted

A cleanup script calls the Claude API's beta Delete a Memory Store endpoint, which irreversibly removes a memory store, and saves the JSON reply in `response.json`. The submitted change logs the result:

```bash
echo "deleted $(jq -r '.id' response.json)"
```

**Comment 1: switch fields.** The reply is a `BetaManagedAgentsDeletedMemoryStore` object, the confirmation that a `memory_store` was deleted. Its fields are `type`, `memory_store_id` and `id`. The `id` field does contain the deleted store's ID, but it is deprecated, and `memory_store_id` is its replacement.

**Comment 2: confirm what the file holds.** The script prints "deleted" without looking at the kind of object that it received. A 200 response has this shape:

```json
{
  "id": "id",
  "memory_store_id": "memory_store_id",
  "type": "memory_store_deleted"
}
```

In a deletion confirmation, `type` equals `"memory_store_deleted"`, so the script can test for that value before it reports success.

**Comment 3: say what was lost.** The `memstore_...` identifier in `memory_store_id` points to a store that can no longer be retrieved, and the same holds for all its memories and versions. The log line should tell a later reader that.

Suggested revision:

```bash
if [ "$(jq -r '.type' response.json)" = "memory_store_deleted" ]; then
  echo "deleted $(jq -r '.memory_store_id' response.json) with all memories and versions"
fi
```